To decide which of an agent's tool calls may go ahead in Claude Managed Agents, a developer uses permission policies. One mechanism handles calls to the agent toolset, calls to tools from MCP servers, and calls to the custom tools that the developer's application runs. Because the product has beta status, it comes with a beta header, whose value is `managed-agents-2026-04-01`.